**`idempotentHint` and `readOnlyHint`**

`idempotentHint` and `readOnlyHint` are two `annotations` in an MCP tool's `tools/list` entry. Setting either to `true` tells Claude Code that the tool is safe to call twice, so a call pending when a connection to an HTTP server or claude.ai connector closed can be repeated once. `idempotentHint` means the tool can change something, but calling it again with the same arguments is safe. `readOnlyHint` means the tool changes nothing. These fields mark `set_issue_status` as safe to repeat:

```json
{
  "name": "set_issue_status",
  "annotations": {
    "idempotentHint": true
  }
}
```